Some notes from a veterinary clinic's booking bot should stick and others should fade. "The pet is a rabbit" matters for the rest of the chat, while "the 3 p.m. slot just opened" matters for one answer.

In the Claude Messages API, both go in `role: "system"` messages inside `messages`, and the `clear_at` field sets how long the model receives each text. With `"never"`, the default, the message renders (its text reaches the model) at its position on every request that includes it. With `"next_user_message"`, it renders only while no `role: "user"` message follows it.

```json
[
  { "role": "user", "content": "Can Biscuit be seen today?" },
  { "role": "system", "clear_at": "never", "content": "The pet is a rabbit." },
  { "role": "system", "clear_at": "next_user_message", "content": "The 3 p.m. slot just opened." }
]
```

Turn-scoped messages are in beta and need the header `mid-conversation-system-clear-at-2026-08-21`. A user message holding only `tool_result` blocks also counts as a later user message.